**Q: I run an authorization server that MCP clients log in through. Is there anything I should add to my authorization responses to identify myself, and do I have to announce it somewhere?**

Yes to both. Under SEP-2468, a Final Model Context Protocol (MCP) proposal created 2026-03-25, MCP authorization servers SHOULD include an issuer parameter, `iss`, in their authorization responses as RFC 9207 defines it. That covers error responses as well as successful ones. Once your server sends `iss`, advertising it is a MUST, done in your authorization server metadata:

```
authorization_response_iss_parameter_supported: true
```

Sending the parameter is therefore recommended, while declaring it is mandatory for any server that sends it. SEP-2468 reflects the design at acceptance, so check the current MCP specification and changelog for later changes.